**I only get 20 Workspaces back from the Claude API. Is that a hard cap?**

No, 20 is just the default page size. The List Workspaces endpoint, `GET /v1/organizations/workspaces`, accepts an optional `limit` query parameter that sets how many items come back per page. It defaults to `20` and accepts values from `1` to `1000`.

```bash
curl "https://api.anthropic.com/v1/organizations/workspaces?limit=1000" \
    -H 'anthropic-version: 2026-10-21' \
    -H "Authorization: Bearer $ANTHROPIC_API_KEY"
```

The real ceiling is 1000 per page. If your organization has more Workspaces than the limit you chose, the response has `has_more` set to true, and you fetch the next page by passing the response's `last_id` value as the `after_id` query parameter.